Not every hive inspection turns up a pest, and a beekeeping app's Java developer would like Claude to skip that value on clean visits. The first attempt looks like this:

```java
@JsonProperty(required = false)
public String pestFound;
```

The generated schema still lists `pestFound` as required. That is how structured outputs work in the Claude Java SDK: the feature constrains Claude's reply to a JSON schema derived from a class, and class-derived schemas mark every property as required. The `false` value is ignored.

One workable design keeps the field and defines a value for the empty case, using Jackson's `@JsonPropertyDescription`, which adds a description to that field in the schema:

```java
static class Inspection {
    public String hiveName;

    @JsonPropertyDescription("The pest observed, or 'none' if no pest was seen.")
    public String pestFound;
}
```

The app then treats `none` as a clean inspection.